Controlling whether Claude Code may change models is possible with a hook that returns a `permissionDecision`, the field also used for tool calls in `PreToolUse`. To cancel the change, the hook returns `"deny"`, and to permit it, `"allow"`. Requesting confirmation with `"ask"` works only for `/model` in an interactive session, since anywhere else it counts as a refusal. The event for this hook is `PreModelSwitch`.